A town planner named Helen has a 400-page transport study to understand. She has been cutting it into ten-page pieces and asking about each one separately, and she keeps losing the links between chapters.

Claude's large context window, the amount of material it can take in and consider within one conversation, makes the slicing unnecessary here. It can ingest 200K+ tokens, the units in which that window is measured, which comes to about 500 pages of text or more. Helen can upload the whole study and ask Claude questions that span its chapters in a single conversation. For still more extensive materials, up to 1M tokens are available on Pro, Max, Ultra, Team and Enterprise plans, and only when using supported models. The Free plan is not among the plans listed for the 1M token size.